The Colibird plugin, which appears in the Claude marketplace, includes skills that help Claude Code draft replies. According to its listing, these are drafts for the user to send. The same set of skills helps Claude Code read Mail, Calendar, Teams, OneDrive, files and Office documents on a Mac or Windows PC through Colibird's LMCP connector. The listing names the LMCP app as a requirement.